**One organization, one profile, per app**

Two user profiles of the same app can't both be linked to one customer's Claude organization at once, and a single profile can't be linked to two organizations at once. Both rules apply in the linked billing beta of Claude Platform OAuth. They are limits on the record that pairs the organization with the profile: one at a time for the organization and app, and one at a time for the profile. That record is called a connection.